**"Show previews in local notifications"**

"Show previews in local notifications" is an option in Claude Code's `/config` that governs what desktop notifications reveal. Version 2.1.353, released December 18, 2026, changed those notifications on most claude.ai accounts to show the session's name and the start of Claude's reply. Turning the option off hides both.